**Multiple Reference Images in QuickDesign**

QuickDesign's command-line interface generates AI images and videos, and the QuickDesign skill in the anthropics/claude-plugins-community repository teaches Claude how to use it. Two of its generation commands take more than one input photo: `quickdesign image generate --model nano-banana-2`, which edits images, and `quickdesign video generate --provider seedance`, which runs Seedance 2.0 R2V (reference-to-video). In both, the `--reference-image` flag can be repeated once per photo.

Order determines identity. The first photo submitted becomes `@Image1`, the second `@Image2`, the third `@Image3`, and so on. The prompt points at photos through these labels rather than describing them. Attaching several files is not enough, the skill notes, because it does not tell the model what role each one plays. A prompt has to spell out the relationship, as in `"@Image1 holds @Image2 / @Image3 in her right hand."`

The skill states one hard rule. When a user has uploaded several photos of the same subject, such as a product from the front, top and in detail, an actor in two outfits, or a setting from two angles, Claude passes all of them as references. Putting those details into prose instead counts as a regression, since the model must imagine what the words meant and almost always invents details that differ from what the user has.

A sneaker illustrates the problem. Given the words "beige sneaker with suede toe and ripstop body", nano-banana-2 or Seedance 2.0 paints a generic shoe that fits the description, according to the skill, and interpolates the stitching pattern, sole color, lace weave and brand-specific silhouette. That result fails in a UGC (user-generated-content style) product ad. Passing the photo as `@Image2` and telling the model to match it exactly, replicate its textures and invent nothing leads it to copy pixels rather than imagine.